**Creating a cautious agent in Python**

*While I'm still testing my new agent, I'd like none of its built-in tools to fire until I say yes. What do I pass when I create it?*

Give the agent toolset a default permission policy of `always_ask`. With the Python SDK for Claude Managed Agents (beta), pass it in `tools` to `client.beta.agents.create()` along with `name` and `model`:

```python
agent = client.beta.agents.create(
    name="Release Helper",
    model="claude-opus-5-6",
    tools=[
        {
            "type": "agent_toolset_20260401",
            "default_config": {
                "permission_policy": {"type": "always_ask"},
            },
        },
    ],
)
```

The policy in `default_config` applies to every tool in `agent_toolset_20260401`, so each call waits for your approval. Without `default_config`, the API enables the toolset with `always_allow`; Amazon Bedrock uses `auto`, or `always_ask` where `auto` isn't available.